Enabling or disabling member tools changes how many input tokens a Claude computer use or browser use request consumes, so round figures may not match your configuration. For an advance estimate with `browser_toolset_20260801` or `computer_toolset_20260801`, call the token counting endpoint. Once the request has run, the precise number is available in the response, in its `usage` object.